A nightly job that tags products for an online hardware store logs only "request failed," so the developer cannot tell one failure from another the next morning. In the latest Claude API Python SDK, `anthropic.APIStatusError` represents an error response and carries six fields worth logging.

`status_code` is the HTTP status. `type` holds `error.type`, and `api_message` holds `error.message`. `error_code` is `error.details.error_code`, if there is one, while `details` is the `error.details` value, if any. `request_id` gives the request's ID.

```python
client = anthropic.Anthropic()

try:
    client.messages.create(
        model="claude-opus-5-6",
        max_tokens=1024,
        messages=[{"role": "user", "content": "Tag this product: brass hinge"}],
    )
except anthropic.APIStatusError as e:
    print(e.status_code, e.type, e.api_message)
    print(e.error_code, e.details, e.request_id)
```

Not every error has an error code or details, so the tagging job's log format should allow those two columns to be empty.